**Q: Is Photo Album Builder something Anthropic built itself? I noticed it has an Anthropic label on it.**

No. MegaScenes made Photo Album Builder, and the listing credits it with the line "Made by MegaScenes." The label you saw reads "Anthropic verified," which is a status the plugin carries in the Claude plugin marketplace, where it is listed. Authorship and verification are two separate things here: MegaScenes is the maker, and Anthropic's name appears on the verified mark. The plugin's job, as its listing describes it, is to help you choose photos from your library and export them as one album sheet saved in your MegaScenes account.